**Exercise: sort six activities by Access Transparency coverage**

Assume an organization has Access Transparency enabled everywhere it can be. A surface is *covered* when an Anthropic employee's view of its content generates an `anthropic_access` event in the Compliance API. Mark each activity covered or not covered, then check the answers.

1. A backend sends a support ticket's text inside a Messages API request to `api.anthropic.com`.
2. A developer refactors a module with Claude Code, authenticated by an API key.
3. A nightly job submits work through the Message Batches API and uploads documents with the Files API.
4. An engineer tests a prompt in the Playground in the Claude Console.
5. An analyst chats on claude.ai with a Claude for Enterprise seat, and later on a personal Claude Max plan.
6. One service calls Claude Platform on AWS, and another calls Claude Models on Google Cloud (Anthropic managed).

**Answers**

1. Covered. Claude API coverage includes prompts, completions and data directly embedded in the API inputs.
2. Covered. Claude Code with an API key is treated as Claude API traffic.
3. Not covered. Both APIs are left out, matching their status under zero data retention (ZDR).
4. Not covered, even if the same prompt later runs through the Claude API.
5. Neither is covered. Claude for Enterprise seats are excluded, as is Claude for Work. Max is a consumer plan, and consumer plans (Free, Pro, Max and Ultra) are not eligible.
6. Both are covered. Events for Claude Platform on AWS are found in the Compliance API rather than AWS CloudTrail. Events for the Anthropic-managed Google Cloud offering are also in the Compliance API, read with Google Cloud credentials.